**`managed-settings.json` and `managed-settings.d/`**

`managed-settings.json` is the file-based form of Claude Code managed settings, the policy an administrator sets for every machine in an organization. The administrator places it at the system path for the platform. Beside it sits an optional drop-in directory, `managed-settings.d/`, which accepts additional settings files. This file route is one of three delivery mechanisms, next to server-managed settings and MDM policies.